An output guardrail that has Claude return product IDs or similar lookup values depends on structured outputs, and with some models that feature can be turned off or changed. For a builder counting on it to keep a Claude Platform offering non-promptable (limited by the product, not just by a prompt), the thing to look at is whether a customer-managed key is in use, and then which features that key affects.